**Who can approve a breaking change to the MCP spec? And how do I find out who those people are?**

Core Maintainers do. In the Model Context Protocol (MCP) project, they approve breaking changes and major specification revisions, and they vote on SEPs (Specification Enhancement Proposals) and on governance matters. Approving new Maintainers is also their privilege.

Their access is broader than a Maintainer's. A Maintainer has merge rights in the areas they own, while a Core Maintainer holds administrative rights on all MCP repositories. To see who holds the role, check `MAINTAINERS.md` in the `modelcontextprotocol/modelcontextprotocol` repository on GitHub, where Core Maintainers are listed.